**Honestly, I don't want to touch two hundred laptops every time we tweak a Claude Code rule. Is there a central place to change policy, and how often do machines check it?**

Server-managed settings fit that need. They are the delivery mechanism to choose when you want one place to change policy for a claude.ai organization without touching each machine.

You deliver them in the claude.ai admin console or on a self-hosted Claude apps gateway. Claude Code fetches them at startup and polls hourly, and some changes need approval. If your machines also receive a policy through MDM or a file, note that Claude Code by default uses one mechanism and ignores the others.